**Q: Setting up a public webhook endpoint is a hassle. I assume my Zoom RTMS bot can just poll the API until the stream is ready?**

It can't. The RTMS (Real-Time Media Streams) bot example in the Zoom plugin, a partner-built Claude plugin in anthropics/knowledge-work-plugins, marks this as critical: RTMS requires a webhook, and there is no polling alternative. The bot has to receive the `meeting.rtms_started` event, through which Zoom sends the signaling and media WebSocket URLs. If that webhook never arrives, the example treats RTMS as unavailable and says the bot should abort. Its prerequisites accordingly include a webhook endpoint that uses HTTPS and is publicly accessible.